**Q: We have a Claude Code plugin that needs fitting to our team's tools. I assume cowork-plugin-customizer in the Plugin Management plugin is the skill for that?**

That's correct. In the Plugin Management plugin from the Claude marketplace, `cowork-plugin-customizer` is the skill that customizes a Claude Code plugin for a specific organization's tools and workflows. Its description lists the kinds of requests it is meant for, including "customize plugin", "set up plugin", "configure plugin", "tailor plugin" and "adjust plugin settings". Asking to tailor a plugin to your team's tools is exactly that kind of request. If you wanted a brand-new plugin instead, the other skill in Plugin Management, `create-cowork-plugin`, handles creating one from scratch.